**Bringing back or dismissing the cards beside the chat**

The cards next to the chat in Claude Desktop's Code tab, called the session details panel, can be put away and recalled. They may also vanish when a mod's backdrop shows, and the same recall control restores them. Look in the session's title bar, or open its **⋯** menu and check **View options**. The controls are labeled **Hide session rail** and **Show session rail**. Where the title bar has a different button in their place, its name is **Activity panel**.